**Moving a personal account into the company**

Chiara has used a personal Claude Max account for her marketing work, and her employer now wants it moved into the company's organization. She has an unspent prepaid balance for extra usage and fears losing it, having read that such purchases can't be refunded.

Her balance is usage credits, the pay-as-you-go option on Claude Pro, Max, and Ultra. These purchases are generally non-refundable, but credits bought directly from Anthropic are refunded in these cases:

- The user upgrades to Team in place.
- The user moves a personal account to an organization.
- The user closes the account using the **Start fresh** option.
- The account closes at a domain claim deadline.

Chiara's move is the second case, so her remaining credits are refunded if she bought them directly from Anthropic. Credits she has already used are never refunded.